Choosing which regulators and feeds to monitor happens during the cold-start interview of the regulatory-legal plugin, run as `/regulatory-legal:cold-start-interview`. That interview needs a menu of candidates to pick from. The menu carries URLs checked as of May 2026, along with a caution that feed addresses change, so any feed that goes quiet should be re-verified. It is the Regulatory Source Catalog (`source-catalog.md`), a starting list for the reg-feed-watcher skill in Anthropic's claude-for-legal repository on GitHub.